A game studio's build engineer has been hand-typing a description of every server tool for Claude, and the list goes stale whenever a colleague adds one. The Ruby client in the Model Context Protocol (MCP) tutorial "Build an MCP client" (docs version 2026-07-28) generates the list instead. It maps each tool the MCP server reports into the Anthropic tool format, which uses three fields: `name`, `description` and `input_schema`. On the way back, it sorts Claude's response by pattern-matching two Anthropic Ruby SDK classes: `Anthropic::Models::TextBlock` for reply text and `Anthropic::Models::ToolUseBlock` for a request to run a tool.

```ruby
available_tools = @mcp_client.tools.map do |tool|
  { name: tool.name, description: tool.description, input_schema: tool.input_schema }
end

response.content.each do |block|
  case block
  when Anthropic::Models::TextBlock
    final_text << block.text
  when Anthropic::Models::ToolUseBlock
    tool_uses << block
  end
end
```

Here `@mcp_client` is the connected `MCP::Client`.